Your agent may be able to delegate tasks to subagents (helper agents that take on part of a job) and still do so less often than you want. The fix is prompt text that states explicitly when a subagent is desirable. Low delegation of this kind matches the default of Claude Opus 4.8, which tends to spawn fewer subagents but can be steered through prompting.